**Comparing the Six Skills in Windsor.ai for Local Business**

The Windsor.ai for Local Business plugin for Claude includes six skills. They differ in the platform that they cover and in the kind of work that they do. The three social skills are for organic activity.

| Skill | Coverage |
|---|---|
| `google-business-profile` | Location views, clicks, calls, direction requests, search keywords, reviews and ratings, local posts and photos |
| `local-business-insights` | Reports on local businesses and multi-location brands, including bookings and food orders per location |
| `facebook-organic` | Page and post insights: views, reach, engagement, reactions, follows, video and Reels plays |
| `instagram` | Account and post insights: reach, views, likes, comments, saves, shares, follower growth |
| `linkedin-pages` | Follower growth, page views, post impressions, clicks, reactions, comments, shares, engagement rate |
| `local-business-get-started` | Setup |

Two skills draw on Google Business Profile. The `google-business-profile` skill covers the platform itself, from metrics to posts and photos, while `local-business-insights` is oriented toward reporting on a business or a brand with many locations.

Among the social skills, `facebook-organic` can reply to, hide or unhide comments. The `instagram` skill handles comments too, and it publishes image, carousel, Reel and story posts. For company pages, `linkedin-pages` adds breakdowns of followers and visitors by industry.

The setup skill stands apart from the rest. `local-business-get-started` signs the user in to the Windsor.ai MCP server and links Google Business Profile locations along with accounts such as Instagram, TikTok and the business's Facebook Page, with a first answer as its goal.